**The repository's `.claude/skills/` in Claude Code cloud sessions**

Committing a skill to the repository's `.claude/skills/` folder is a way to make it available in Claude Code cloud sessions, as an alternative to enabling it for your claude.ai account. The file goes at `.claude/skills/<skill-name>/SKILL.md`. For cloud threads in a project, check which threads load it rather than assuming that all of them do. Plugins enabled only in your user settings don't load in cloud sessions, so such a plugin won't deliver a skill there.